**Q: As far as I know, a Claude chatbot has to resend the full chat history with every request. Is there any way around that in Python?**

There is, in beta. The Anthropic Python SDK offers message threads: a message thread keeps the conversation on the server, so each request sends only the new messages instead of the whole history. You create one with `client.beta.messages.thread(...)`, which takes the same arguments that `create()` takes. Creating the thread sends nothing. The first request goes out with the first turn.

```python
thread = client.beta.messages.thread(
    model="claude-sonnet-5-6",
    max_tokens=1024,
    system="You are a support agent for Acme.",
)  # nothing has been sent yet

first = thread.send({"role": "user", "content": "My order #4821 hasn't arrived."})
```